**Q: We embed the Claude Agent SDK for TypeScript in our own host and want to supply model prices ourselves. Is that possible, and do our prices always take priority?**

It is possible under one condition, and your prices do not always win. Version 0.3.246 added `modelPricing` support in the `managedSettings` option, for hosts that set `CLAUDE_CODE_PROVIDER_MANAGED_BY_HOST`. If your host doesn't set that, the support doesn't apply to it. Even when it does, an admin-managed settings source that sets `modelPricing` still takes precedence over the value you pass. To see which price table a model's `costUSD` came from, check `modelUsage[*].costBasis`, which the same release introduced with the values `'list'`, `'managed'` and `'unknown'`.